**`claude-opus-5-6` and `claude-sonnet-5-6` in Claude Code**

`claude-opus-5-6` is the model ID of Claude Opus 5.6, and `claude-sonnet-5-6` is the model ID of Claude Sonnet 5.6. Claude Code 2.1.354, released December 21, 2026, added both and made them the default Opus and default Sonnet models on most plans and providers. Each has 1M context. Opus 5.6 was listed at $4/$20 per Mtok (million tokens) and Sonnet 5.6 at $2/$10 per Mtok. At that release, Amazon Bedrock's Mantle endpoint (`bedrock-mantle`) did not offer either model yet.